One save, made at the very end, is how a Claude Platform on AWS workspace is moved onto Enterprise Frontier Safeguards (beta). Saving between steps is the mistake to avoid. Before that save come three selections: the **Enterprise Frontier Safeguards** card, the storage, and optionally a customer-managed key. All of them are made on the Claude Console's Data retention page, once the selector at the top has been changed from **Organization** to the target workspace.